**Reviewing a pull request that downgrades our model to save money. Before I approve a quality hit, is there a Claude API saving we should have taken first?**

Check whether prompt caching is on. Anthropic's cost and intelligence guide ranks it as the largest free win, meaning a lever that cuts spend without touching quality. A model downgrade is a tradeoff instead. In Anthropic's 20-issue triage job on Claude Sonnet 5, a run cost $3.36 with caching off and $0.57 with caching on and no input trimming.

The prompt caching documentation at platform.claude.com/docs/en/build-with-claude/prompt-caching explains setup, cache lifetimes and diagnostics. When estimating your own saving, use your model's rate, since the price of a cache read differs by model.